**ML-DSA-44 in Claude Code's TLS handshakes**

ML-DSA-44 was taken out of Claude Code's TLS handshakes with most non-Anthropic servers in version 2.1.359, released January 5, 2027. The removal altered the JA4 fingerprint of those connections. Anyone whose firewall has JA4 rules was told to add the new fingerprint and to leave the old one in place as well.